**An autoscaler that only needs to see the queue**

A music-transcription service adds machines when jobs pile up for its agents. Its scaling script was given the same broad role as the machines that do the jobs, on the guess that anything touching the queue needs it.

On Claude Models on Google Cloud (Anthropic managed), the script can drop to `roles/claude.viewer`. That role holds the Google Cloud IAM permission `environments.get`, which is enough to read an environment, its work queue, the queue's statistics and a single work item:

```
GET /v1/environments/{environment_id}
GET /v1/environments/{environment_id}/work
GET /v1/environments/{environment_id}/work/stats
GET /v1/environments/{environment_id}/work/{work_id}
```

One GET route is the exception. `GET /v1/environments/{environment_id}/work/poll` is how a self-hosted sandbox worker polls for work, and it needs `environments.processWork`, which only `roles/claude.user` and `roles/claude.admin` hold. The scaling script should read `/work/stats` and leave `/work/poll` to the workers.